**`resumption_token_required`: missing token**

`resumption_token_required` is a 400 `invalid_request_error` code in Resumable Messages, a Claude Platform beta. It occurs when a request has no resumption token and `messages` ends in a server tool call, a server tool result, or an incomplete `thinking` block. On a message thread, it also occurs when a continue request from a paused response has no token and empty `messages`. Send the token. If you have none, continue without a token by retrying an earlier resuming request, starting again, or asking Claude to continue.